**Q: Our past research is spread over several systems. How would Claude answer a question that touches more than one of them?**

Anthropic's guide "The AI investment firm" covers this under researching the team's archives. It says Claude Enterprise connects to three kinds of system: internal document search, vendor data and the research management system. Because of those connections, investment teams get answers that cite multiple sources. The guide counts the firm's own research history as part of what Claude reads for analysts and deal teams, and it lists analysts' ability to search the team's past notes and models among the outcomes of this front-office work.